**Why individual Claude users see no change from 30-day retention**

Inputs and outputs on Claude's consumer surfaces are already retained by Anthropic, so the requirement to keep prompts and outputs of covered models (Mythos-class models and similarly capable future models that Anthropic designates) for 30 days changes nothing there. Someone working in Claude.ai, in Claude Code, or elsewhere in the web, desktop, or mobile apps is not affected by the June 9, 2026 policy when that use falls under a consumer plan: Claude Free, Pro, or Max.